**My Claude agent resends the same long instructions on every turn, and I honestly have no idea where my tokens go. Where do I begin?**

Two practices address this. For the repetition, implement prompt caching, which reduces what you pay for context that is sent again and again. The price of a cache read differs by model; on Claude Sonnet 5.6 it is $0.10 USD per million tokens, against $2 USD for base input.

For the visibility problem, track your token consumption over time. Usage patterns show where there is room to optimize. You don't have to build a dashboard first, because usage tracking is available in the Claude Console at platform.claude.com.